**Q: I've been advising for years, and I generally figure a client's private fund holdings sit in the same trust as their brokerage accounts. Does the estate brief skill assume the same?**

It doesn't. The estate-and-tax-brief skill in Anthropic's Claude for Financial Advisors plugin warns that alternative investment positions are often held in a different entity or trust than the liquid book, so Claude is told not to assume they match. It pulls their titling and beneficiary data from the alts platform, for example CAIS or iCapital.

An alts position may carry no account number. The skill therefore matches it to a custodian account on two things: the same fund in the custodian's positions and the same owners.